The team behind a support-ticket triage tool is about to run a repository-wide search and replace that strips fixed reasoning allowances from all Claude API calls. Most calls go to Claude Sonnet 4.6, but the ticket tagger uses Claude Haiku 4.5 and an older escalation summarizer uses Claude Opus 4.5.

Those two call sites should be excluded from the sweep. Claude Opus 4.5 and Claude Haiku 4.5 have only extended thinking, the mode with `thinking.type` set to `"enabled"` and a token count in `budget_tokens`. Adaptive thinking, where `output_config.effort` sets the depth, isn't available on them. Their requests keep a Python argument of this form:

```python
thinking={"type": "enabled", "budget_tokens": 10000},
```

The budget can go once those features move to a model that has adaptive thinking. The summarizer needs that move planned, because Claude Opus 4.5 is itself a deprecated model.